**Naming a winner from hundreds of test rows**

A team lead at a travel agency asks Mateo a simple question: which model did best? Mateo has a pandas DataFrame, `df`, with `provider`, `prompt` and `score` columns built from the output of Promptfoo, an open source LLM evaluation toolkit. A provider is a model setup under test, such as "Haiku: T-0.0" for Claude 3 Haiku.

The Claude Cookbook guide "Retrieval augmented generation" (July 2, 2024) ranks providers in Python this way:

```python
result = df.groupby(["provider", "prompt"])["score"].mean().unstack()
result = result.fillna(0)
result["Average"] = result.mean(axis=1)

best_provider = result["Average"].idxmax()
worst_provider = result["Average"].idxmin()
```

The first line averages scores for each provider and prompt pair. NaN values become 0, and `Average` holds each provider's mean across all prompts. `idxmax()` and `idxmin()` on that column return the best and worst providers. Because gaps count as 0, a missing pair lowers that provider's average.